A MakeBox sign-in and a connected CRM location, meaning a location in a customer relationship management system, are what a user supplies to get started with MakeBox's Claude plugin. Access over MCP, the Model Context Protocol, is subscribed to separately. These terms apply to the Claude marketplace plugin named AI Social Hub by MakeBox.